**Finding the plugin behind export_context and get_agent_prompt**

For context, one Claude marketplace listing names two tools, `export_context` and `sync_context`. Alongside them it names `get_agent_prompt`, `get_workspace` and `get_constitution`, which brings this context, prompt and workspace group to five tools. The plugin that lists them is Pathmode, which describes itself as giving AI agents strategic context, dependency graphs and implementation prompts from a product team's Intent Layer.